**Lab exercise: Azure Key Vault for a server on Kubernetes**

*Goal.* Configure a self-hosted Claude Managed Agents server to write the secrets of new vault credentials to Azure Key Vault, and prove that it can.

*Part 1: the key vault.* Set aside a key vault for this deployment alone, and make sure that it uses Azure role-based access control. A shared one won't do, because an Azure role applies to the whole key vault and can't be narrowed to a name prefix.

*Part 2: the settings.* Add this block to the server's settings file, with your own key vault's URL:

```yaml
secret_store:
  type: azure_key_vault
  vault_url: https://my-vault.vault.azure.net
  prefix: cma-server-prod--
```

The server authenticates to the key vault with Microsoft Entra ID, the same way that it authenticates for Microsoft Foundry.

*Part 3: the role.* Open `azure-key-vault-role.json` in the archive's `iam/` directory and replace `SUBSCRIPTION_ID`. Create a custom role from the edited file. Assign that role, on the key vault, to the identity that the server runs as.

*Part 4: the check.* Run `cma-server validate-store -config /etc/cma-server/config.yaml` as a Kubernetes Job under the server's service account. The command must run where the server runs and with the server's environment. It doesn't start the server. It creates a test secret under the prefix, reads the secret, and deletes it.

*Completion criteria.* The Job's last line says `pass`, and its exit code is `0`. With Azure Key Vault, get this result against your own key vault before you rely on it.

*Review question.* When is the check due? Answer: before the server's first start, and again after any policy change.